How do you learn whether a new plugin exists after the request to make it got no answer? On Claude Platform, the Plugins API lets the name do the work: in the normal case, one marketplace contains a single plugin per name. A second attempt either succeeds, which means the first almost certainly stored nothing, or meets `409 plugin_name_taken`, which calls for a look at the existing plugin. So the check for a failed Create a plugin call is to send Create a plugin again.